**Q: If Claude Fable 5.2 punishes any edit to history or `tools`, how is a multi-hour agent supposed to shrink context or change its toolkit?**

Two beta features exist for those jobs. The prefix check, which returns a 400 error when something before a thinking block has changed, requires an append-only history, and both features help you keep it so.

- **Compaction on demand:** send the `compact-2026-09-04` beta header, and you choose when older turns are replaced with a summary.
- **Mid-conversation tool changes:** add or remove tools in a `role: "system"` message and leave the `tools` parameter untouched.

Claude Fable 5.2 supports both, but model and platform availability is stated separately for each feature, so confirm each one for the platform you deploy on.